# Questions about long-running agents on Claude Haiku 5.5

**Can my agent rewrite earlier turns of its history?**
Not if it sends thinking blocks back to the Claude API. Thinking blocks are the content blocks returned when the model thinks, and on Claude Haiku 5.5 a change to an earlier turn makes them invalid. Treat the conversation as append-only: add turns at the end and leave the previous ones untouched.

**Can a saved session resume under another account?**
Thinking blocks generated by Claude Haiku 5.5 function only in their originating account or an account linked to it. When you replay stored conversations and the replaying account is a different one, route each conversation through the account that produced it. Applications that don't replay across accounts are unaffected.

**Why does the same transcript measure larger than on Claude Haiku 4.5?**
One cause is the tokenizer. Claude Haiku 5.5 uses the newer one that Claude 4.7 and later models use, and it yields approximately 30 percent more tokens for the same text than Claude Haiku 4.5 does. Request and response shapes don't depend on the tokenizer, but anything measured in tokens shifts. Count your prompts again, and review `max_tokens` and cost estimates.

**How do I give the model a budget for the loop?**
Set one with task budgets, which are in beta. Claude Haiku 5.5 does not have context awareness tags injected, a behavior change from Claude Haiku 4.5.